**`--no-invoker-iam-check` or `--allow-unauthenticated` for Claude apps gateway on Cloud Run? What's the difference?**

Both flags admit the unauthenticated requests the gateway needs, given that it runs its own OIDC sign-in and its clients carry no GCP token. They get there differently:

- `--no-invoker-iam-check` turns off Cloud Run's invoker IAM check. You have no `allUsers` binding to manage, and it works under Domain Restricted Sharing. The Google Cloud worked example deploys with this one.
- `--allow-unauthenticated` gives `allUsers` the `run.invoker` role. Choose it when your organization doesn't permit `--no-invoker-iam-check`.

Whichever you pick, leave `--ingress` set so that the service is limited to your corporate network; the example uses `--ingress=internal`.